Tomás does IT support for a hotel group. A ticket from the company's lawyers asks him to add Anthropic's tool for in-house legal work to a laptop, and he wants the exact lines to type.

The tool is the Legal Productivity Plugin, and installing it takes two commands, run in this order:

```
claude plugin marketplace add anthropics/knowledge-work-plugins
claude plugin install legal@knowledge-work-plugins
```

The first command adds Anthropic's GitHub repository anthropics/knowledge-work-plugins as a plugin marketplace. The second installs the `legal` plugin from that marketplace, which is why the name is written `legal@knowledge-work-plugins`.

Installation is the first of three quick start steps. Tomás can tell the lawyers that two remain: writing their playbook of standard positions in a `legal.local.md` file, and connecting their existing tools via MCP, the plugin's way of linking to outside tools.